To match a brief to one particular student, Claude needs to know which format that student uses, how deep their briefs go, and how they prefer to learn. In Anthropic's claude-for-legal repository, these outline and brief preferences and the learning style are read from `~/.claude/plugins/config/claude-for-legal/law-student/CLAUDE.md`. Loading that file is step one of `/law-student:case-brief`, the law-student plugin's skill for briefing cases.